**Welcome note for a new on-call engineer: first checks for fallback credit**

You will get pages about fallback credit, a Claude Platform beta. A model that refuses a request can return a token, and our retry sends it to a fallback model to get credit for cached input. Start with these four questions before you read any application code.

**Is the model supported?** The list is:
- Sonnet: claude-sonnet-5-6, claude-sonnet-5-5
- Opus: claude-opus-5-6, claude-opus-5-5, claude-opus-5
- Fable: claude-fable-5-2, claude-fable-5-1, claude-fable-5
- Mythos: claude-mythos-5-2, claude-mythos-5-1

**Which platform served the request?** The beta runs on the Claude API, Amazon Bedrock (including bedrock-runtime), Claude Platform on AWS, Microsoft Foundry, and Claude Models on Google Cloud in both its Anthropic managed and Google managed forms. Amazon Bedrock and the Google managed offering don't have workspaces, and they tie the token to the caller identity instead.

**What does the refusal's token field look like?** If the field isn't there, add the `fallback-credit-2026-07-01` beta to the first request. If it is there and holds `null`, the usual explanation is that nothing was read from the cache. In both cases, send the retry without a token.

**Where did the retry go?** The fallback model has to be permitted for the specific refusal. Otherwise the API answers with a 400 error that names the model:

```text
fallback_credit_token: is not valid for model `{model}`
```

Pointing the retry at one of the permitted fallback models preserves the token. Dropping the token also clears the error, but it gives up the credit.